**Am I right that the Chief of Staff agent in claude-cookbooks comes with a ready-made script for checking runway and burn?**

Yes. The CLAUDE.md context file of the Chief of Staff agent, an example among the Claude Agent SDK recipes in Anthropic's claude-cookbooks repository, has an "Available Scripts" heading, and the script listed there is `simple_calculation.py`. Its location is given as `./scripts/simple_calculation.py`. The file describes it as a "Quick financial metrics calculator for runway and burn rate analysis." Burn rate means how fast a company spends its cash, and runway means how long that cash will last.